The **Continue with Claude** dialog box, part of the Claude Platform beta for signing up with Claude from a connector, is off for your listing until two things happen: you test it, and you ask Anthropic to turn it on. This dialog box is what people see when they add a connector from the Connectors Directory or a chat suggestion, and choosing **Continue with Claude** adds `idp_hint=claude` to Claude's request.